On Friday afternoon, Devon wanted to keep a record of a deep review of his payments branch, so he redirected the output of a command into a text file. The command ended almost at once, and no findings appeared.

Devon was running `claude ultrareview`, the Claude Code subcommand for ultrareview, a research preview cloud code review carried out by many reviewer agents. In an untrusted folder, the subcommand normally asks `Trust <folder>? [y/N]`. It can't put that question to anyone when output is sent to a file or when it runs in a CI job, so it exits with this message:

```text
Error: Workspace not trusted
```

The exit code is 1. Devon can append `--trust-workspace` (Claude Code v2.1.309 or later) to trust the folder for that run, provided he trusts its code, because git and Claude Code can then run programs named in its git configuration and project settings.